Contributors to an open-source charting library keep leaving comments like "@claude fix this" on two-line bug reports, and the maintainer watches each run wander through the code for a long time. With the Claude Code GitHub Action, which responds to `@claude` mentions in issues and pull requests, clearer context lowers both costs of a run: GitHub Actions minutes and API tokens.

The maintainer has three ways to supply it:

- Ask contributors to write specific `@claude` requests, so Claude needs fewer turns to finish. "@claude fix the overlapping axis labels in the bar chart when there are more than twenty categories" gives it a defined target.
- Add issue templates, so the context is present up front.
- Keep `CLAUDE.md`, the file in the repository root that defines project standards, concise, because Claude reads it on every run.